**Turn two of my Claude API conversation returned `{"cache_miss_reason": null}` under `diagnostics`. Good news or bad?**

Neither yet. In cache diagnostics, the opt-in server-side comparison of consecutive requests on platforms that have it, `{"cache_miss_reason": null}` means that the comparison wasn't ready. Keep sending the `diagnostics` object and check the next turn. When a divergence is found, `diagnostics.cache_miss_reason.type` names the part in which the two requests differed: the model, the system prompt, the tools or the message history. One more value to recognize is `unavailable`. It doesn't describe a cause of the miss; it means that no comparison was made, so you learn nothing from it about where the requests diverged.